The `actions` component of a Zoom chatbot message card holds buttons. The Team Chat skill in the partner-built Zoom plugin for Claude names three button styles: Primary, Danger and Default. In the skill's Chatbot API example, each button sets its look through a `style` field next to `text` and `value`.

```javascript
{
  type: 'actions',
  items: [
    { text: 'View Logs', value: 'view_logs', style: 'Primary' },
    { text: 'Dismiss', value: 'dismiss', style: 'Default' }
  ]
}
```